**Who can link and the "Can't sign in to" message**

**Who can link** is a setting of your OAuth app in the Sign in with Claude beta. When it's limited to your organization, people outside your Claude Console organization see "Can't sign in to" followed by your app's name on Claude's approval page. Opening the app to other people is the fix, and the result depends on approval. If Anthropic has approved the app, anyone can sign in after a few minutes. If it hasn't, only test users can sign in until it does.